Fixing too many of a research project's defining choices creates brittleness, and fixing too few leaves the scientist paralyzed. To resolve that paradox, and on the view that constraints engender creativity, Anthropic's Bio-Research plugin advises fixing a single choice thoughtfully and leaving the rest open. Its scientific-problem-selection skill states this as "Fix one parameter; let the others float," the core principle of its Parameter Fixation Strategy.